# Design note: runner folders and gateway settings, Claude Code 2.1.329

This note is for operators of a Claude Code self-hosted runner or gateway. Unless stated otherwise, the changes shipped in 2.1.329 on November 19, 2026.

**Clone layout.** The runner keeps repository clones in a base folder. When two host names carry the same owner/name, the second host's clone was changed to go under:

```
_repos/clones/<host>/
```

No existing clone moves. Repositories with unusual characters in their address path are handled differently: they clone anew in a new folder. The old clone stays put, but rules and volumes that name the old folder stop applying and have to be pointed at the new one.

**Fixed repository folders.** `--repository-folder` names the folder that sessions use for a repository. The release let it take most folders inside the base folder at `--capacity 1`. Above capacity 1, a folder there stops start-up. A session for another repository that overlaps such a folder is refused.

**Network exposure.** While `access_control.allow_cidrs` is empty, the gateway's start-up warning became a notice at every start, boxed in text logs: never expose the gateway to the public internet.

**Output limits.** Version 2.1.326 had introduced an automatic retry at the limit named in a `max_tokens` error. Version 2.1.329 removed it and advised setting `CLAUDE_CODE_MAX_OUTPUT_TOKENS` to the model's limit behind a gateway whose model takes fewer output tokens. One day later, 2.1.330 (November 20, 2026) reverted the removal, restoring the retry when `max_tokens` exceeds a model's or gateway's limit.